A hospital research coordinator is planning a meeting agenda around a report that has not been generated yet, so he needs to know what it will contain. The clinical-trial-protocol-skill in Anthropic's anthropics/life-sciences repository defines a template for the research summary that its Research Only mode produces. The template has seven sections, in this order:

1. Intervention Overview
2. Similar Clinical Trials
3. FDA Regulatory Pathway
4. FDA Guidance Documents
5. Study Design Recommendations
6. Key Insights and Recommendations
7. Next Steps

Intervention Overview describes the device or drug through its type, indication (the target condition or disease), description and mechanism of action. Similar Clinical Trials lists the top 5-10 similar trials, each with its NCT ID (the identifier of a specific trial), title, phase, status and key findings.